A message thread can change which models server-side fallback tries. In this Claude API beta, which retries refused requests on another model, the API might skip a fallback model when the request is on a thread, and the response then remains a refusal. Falling back to the skipped model requires sending the full conversation without a thread.